A team running self-hosted Claude Managed Agents may want an agent to look up or change records in a service the team relies on, such as its issue tracker. Another team may have in-house tooling that nothing outside its network can reach. Both needs are met by the same feature: connecting the agent to a Model Context Protocol server, usually called an MCP server, which supplies the agent with tools for operating in that other system.